Spring cleaning at a concert-ticketing company includes retiring old Claude credentials. The assigned developer wants to see what each can do and remove the stale ones, but finds only some of them in the Claude Console.

Keys for the Compliance API live in two places, split by type.

Compliance Access Keys (`sk-ant-api01-...`) appear in claude.ai, on the API settings page reached through **API** under **Organization settings**. In its **Keys** section, the **Scopes** column shows each key's permissions, and the same section is where a key gets deleted.

Console Admin API keys (`sk-ant-admin01-...`) are both listed and deleted on the Admin keys page of the Claude Console, at `platform.claude.com/keys/admin-keys`. They have no selectable scopes. Their Compliance API scopes were fixed by when each key was created.

Deletion of either type applies on the next request, so the developer should first confirm that nothing still depends on the key.